Priyanka looks after cloud infrastructure for an online retailer. She gave her proxy a broadly permissioned cloud identity and left it that way, because the proxy has been refusing AWS writes anyway. An upgrade is now on her calendar.

Those refusals may not survive it. When the secrets file of Claude Code's self-hosted Agent Proxy has an `identity:` entry, a newer proxy version can allow cloud calls that the current one refuses, AWS writes and secret reads included.

Before she updates in place or sets up a new proxy, Priyanka needs to do three things:

1. Limit the hosts in the `identity:` entry to what the proxy and sessions need.
2. Limit the grants of the proxy's cloud identity in the same way.
3. Set the variable that blocks dangerous cloud calls.

All three come before the newer Agent Proxy runs.